Sizing up a Claude Opus 5.6 upgrade before committing to it calls for a report rather than edits. Claude produces that list of breakages, with the code left untouched, from the prompt `/claude-api list what breaks moving to claude-opus-5-6. Don’t edit code.` Once the team decides to go ahead, Claude can do the migration work on the existing project. The prompt for that step is `/claude-api migrate this project to claude-opus-5-6`.